**Q: I'm new on a private equity team and have been handed a buyout template to complete for our investment committee. Someone told me Claude's Model Builder plugin has a skill for exactly this. Is that true?**

It is true. The Model Builder plugin in the Claude marketplace includes a skill called `lbo-model`, where LBO stands for Leveraged Buyout. The skill is for completing LBO model templates in Excel. Its description names three settings for that work: private equity transactions, deal materials and investment committee presentations. A buyout template being prepared for an investment committee falls under the third of those, so `lbo-model` is the skill to use.